**Can Claude open email attachments in Gmail? Size limit?**

Yes, under certain conditions. With the Gmail connector, Claude can read an email's attachments of up to 12 MB each. The limit applies per attachment. The chat needs code execution and file creation turned on, and your organization's settings can prevent attachment reading altogether.

A typical use is asking Claude to summarize the PDF attached to an email. If that doesn't work, check whether code execution and file creation is on, whether the file is larger than 12 MB, and whether your organization's settings are blocking it.